**Q: I'm new to the Compliance API. If an admin deletes a whole Claude Code agent proxy profile, will I see the individual destinations and rules that disappeared with it, or only one event?**

You get both the summary and the individual events, up to a limit. In the feed from `GET /v1/compliance/activities`, the deletion itself is a `ccr_agent_proxy_profile_deleted` activity. Each destination deleted with the profile also emits its own `ccr_agent_proxy_destination_deleted` activity, and each rule emits its own `ccr_agent_proxy_rule_deleted` activity. Both kinds have `deleted_with_profile` set, which marks them as part of the profile deletion. Each kind is capped at 100 activities per profile deletion, so a larger profile will not have an event for every item. If `deleted_destinations_unknown` or `deleted_rules_unknown` is true, no per-item activities of that kind were emitted.